**Can CUI go into Claude at all, or is it off limits?**

Most of it can, provided you use the right deployment. Anthropic says most Controlled Unclassified Information (CUI) can be processed in a FedRAMP High environment, and it names three routes: Claude for Government, Amazon Bedrock, or Google Cloud Vertex AI. FedRAMP is an authorization for cloud services, and High is the level these environments hold. Claude for Government is Anthropic's own FedRAMP High offering. On the cloud side, the FedRAMP High setups are Bedrock in AWS GovCloud and Vertex AI with Assured Workloads. Bedrock in the AWS US East/West regions supports only FedRAMP Moderate. Note that Anthropic's wording is "most CUI", so the statement does not cover every category.